Greta administers developer machines and keeps a saved list of Model Context Protocol (MCP) servers up to date by editing it in a text editor. She wants to script the changes, including for servers that are currently offline.

The MCP Inspector CLI's `servers/*` methods read and write the catalog of named servers without connecting to anything:

- `servers/list` reads the catalog and needs no companion flags.
- `servers/show` reads one entry, named with `--server`.
- `servers/add` writes an entry and takes `--server` plus a positional target or `--server-url`.
- `servers/edit` takes `--server` plus what to change.
- `servers/remove` takes `--server`.

```bash
mcp-inspector --cli --method servers/list
mcp-inspector --cli --method servers/add --server myserver --server-url https://api.example.com/mcp
mcp-inspector --cli --method servers/remove --server myserver
```

No server is contacted, so an offline one can still be added, inspected or removed.